**Protected directories in Claude Code**

Protected directories are folders whose writes follow a special rule in each Claude Code permission mode: prompted in `default` and `acceptEdits`, sent to the classifier in `auto`, denied in `dontAsk`, and allowed in `bypassPermissions`. They include:

* `.git`
* `.config/git`
* `.vscode`
* `.idea`
* `.husky`
* `.cargo`
* `.devcontainer`
* `.yarn`
* `.mvn`
* `.claude`, which has a few exceptions, such as Claude's own git worktrees under `.claude/worktrees/`